`.claude/skills/<skill-name>/SKILL.md`, relative to the repository root, is where each skill goes when you store Claude Managed Agents (beta) skills in a codebase. The file uses the same format as a custom skill uploaded through the Skills API. To deliver it, mount the repository with a `github_repository` resource on a session that runs in a cloud sandbox; self-hosted sandboxes lack support for that resource. These files are loaded as instructions to the agent without any review step, so restrict mounting to repositories you trust.

```
.claude/skills/code-review/SKILL.md
```